**"Daily limit reached" on my widget. What's the cap?**

Each custom widget made with Claude for iOS can ask Claude 30 times a day on each device. Once it has used those 30 requests, it can say "Daily limit reached." The cap is counted per widget and per device.

Your plan's usage limits apply as well. Every answer that the widget gets from Claude counts toward them, and so does making the widget or asking Claude to change it. These custom Home Screen widgets, which Claude builds when you ask for one in a chat, are in beta on the Pro, Max, and Ultra plans.